**Halting background work (TypeScript Agent SDK)**

A background task or shell that is still running can be ended by passing its ID, and from Claude Code v2.1.198 onward the same field can hold the agent ID or name of an agent-team teammate or a named background agent. The field is `task_id`, and the tool is `TaskStop`. This example targets a background agent by name:

```typescript
const input: TaskStopInput = { task_id: "test-runner" };
```

Avoid the older `shell_id` field in `TaskStopInput`, which has been deprecated in favor of `task_id`.